Shell startup files were run differently in sandboxed Claude Code sessions on macOS and Linux from version 2.1.349, released December 16, 2026. The change ran them in an empty folder. As a result, aliases and functions that apply only to a project did not load. In Claude Desktop, variables did not load either, and the recommended replacement was to set `env` in settings.